**Mastercard Developers plugin for Claude: how many tools, and what are they called?**

Nine. The Mastercard Developers plugin in the Claude marketplace, which connects an AI assistant to Mastercard's developer platform, lists these tools:

- `get-services-list`
- `get-documentation`
- `get-documentation-section-content`
- `get-documentation-page`
- `get-api-operation-list`
- `get-api-operation-details`
- `get-oauth10a-integration-guide`
- `get-oauth20-integration-guide`
- `get-openfinance-integration-guide`

Going by their names, one tool covers the list of services, three cover documentation and two cover API operations. The last three return integration guides, matching the plugin's authentication guides for OAuth 1.0a, OAuth 2.0 and Open Finance. Every name begins with `get-`.